**Q: How do I make Claude Desktop poll our bootstrap server more often and shorten the restart grace period? I tried on one device and it ignored my values.**

Return two keys in the response from your bootstrap server, the endpoint that sends each user's configuration. `relaunchEnforcementHours` changes how long users can keep working before a required restart, 24 hours by default. `configRecheckIntervalMinutes` changes how often running apps check for a new response, 10 minutes by default. This flat-format example shortens both:

```json
{
  "relaunchEnforcementHours": 8,
  "configRecheckIntervalMinutes": 5
}
```

For the device that ignored them, inspect its profile. If a device's profile sets only app-behavior keys, Claude Desktop can take these two keys from the profile alone and ignore the response's values.